When a bucket named for customer-owned storage is already in use or was in use recently, the remedy is to pick another bucket. The Claude API's beta Update Google-Managed Project Data Controls endpoint signals this case with HTTP status 409 and the code `storage_in_use`. The replacement goes in the `buckets` map under `storage`, with its Cloud Storage name in `bucket_name` and the decimal number of the Google Cloud project holding it, written as a string, in `project_number`.

```json
{ "bucket_name": "my-other-bucket", "project_number": "123456789012" }
```